The `fto-triage` skill of the ip-legal plugin, in Anthropic's claude-for-legal repository, has a rule for vague intake answers. If a user describes the product only as something like "an AI agent" or "a database," the skill tells Claude to push once, with this wording: "Give me the technical essence — what does the thing do, how does it do it, and what's the piece you think might be novel? Patent claims live at that level." The follow-up is made a single time.